**Q: Where does Claude for Manufacturing onboarding save things? Export folder?**

A: Never the export folder. The `onboarding` skill tells Claude to write the two files that `plant_setup.py find` names, and then the two pages. The plant profile goes to `profile_path`, and there each commercial rate (labor rate, burden rate, margin rules, downtime cost per hour) appears only as its state, without the number. The rate values themselves go to `rates_path`. Both writes wait for your yes on the draft. If no location is writable, the instruction is for Claude to say so, print both, and stop.